**Alert routing for Claude API limit errors: who gets paged**

A limit error from the Claude API needs either a budget owner or a backoff, and the status code plus message usually shows which. The Python function below takes the HTTP status, the parsed error body, and the value of the `retry-after` header (or `None`).

```python
def route(status, body, retry_after):
    error = body["error"]
    if status == 400 and error["type"] == "invalid_request_error":
        if error["message"].startswith(
            "You have reached your specified workspace API usage limits"
        ):
            return "page workspace owner"
        if error["message"].startswith(
            "You have reached your specified API usage limits"
        ):
            return "page organization admin"
    if status == 429 and retry_after is not None:
        return f"wait {retry_after} seconds"
    return "inspect message"
```

**The 400 branches** catch spend limits that the organization set for itself. The word `workspace` in the opening phrase separates a workspace limit from an organization limit. Either message states when access resumes, and the person paged can restore it earlier by raising or removing the limit.

**The 429 branch** handles responses that name a wait in seconds. On the Messages API, a 429 follows when traffic exceeds requests per minute, input tokens per minute, or output tokens per minute for a model class, and the error describes which one. A sharp increase in usage can also produce a 429 through a ramp limit, the per-model cap on how quickly token usage may grow.

**One case lands in the 429 branch despite resembling the 400s.** The Claude Code workspace has its limits checked separately, and Claude Code requests over that workspace's limit can receive a 429 with `retry-after`. An alert that watches only for HTTP 400 will miss those requests.